A continuous-improvement engineer assumes that a plant assistant is useless until someone wires it into the MES, the system behind her production reports. Nobody at her site has done that.

The Claude for Manufacturing plugin does not rest on such a link. Its data foundation is a folder where the plant's existing scheduled exports land, on a predictable path and cadence. Group 3 of the onboarding interview sets this up in four moves:

1. Claude asks: "Your MES and inspection reports get dropped somewhere on SharePoint or OneDrive on a schedule. Where do they land?"
2. It lists what is actually there.
3. It infers what each file is from its headers and has the user confirm each one.
4. It records the refresh cadence and coverage window per file.